**What is the Voila API plugin I see in the Claude plugin marketplace?**

It is an integration guide for the Voila API, packaged as a plugin for Claude. The marketplace listing calls it "a definitive integration guide for the Voila API by The Despatch Company", and that word "definitive" is the listing's own description. An API (application programming interface) is the set of requests that one program uses to talk to another, and Voila's is a REST API for shipping work such as creating shipments and tracking them. The plugin supplies Claude with documentation about that API so that, once it is installed, you can ask Claude questions about Voila operations.